**Three checks before the agent offers an action**

Before proposing a one-click action in the Claude Agent SDK email-agent demo, the agent has three things to get right. The chosen template must fit the exact operation. The parameters must cover everything that the template's schema lists as required, so a template with the schema below needs a `recipient`. The description should spell out fully what the action does. In the system prompt text of the demo's Actions Specification (v2), these appear as "Use Correct Template", "Validate Parameters" and "Provide Rich Context".

```typescript
parameterSchema: {
  type: "object",
  properties: {
    recipient: { type: "string", description: "Email recipient" },
    subject: { type: "string", description: "Email subject" }
  },
  required: ["recipient"]
}
```